# The round loop of /math-proof:siege

The `/math-proof:siege` skill, part of the math-proof plugin for Claude Code, attacks a mathematics problem in rounds numbered 1 to MAX_ROUNDS (14 by default). All files go in a run directory called DIR. A round has four steps.

In **Plan**, a single `math-proof-judge` sub-agent is launched with the plan brief and writes self-contained questions, called queries. In **Check**, the bookkeeping script ledger.py issues a verdict on that plan. In **Wave**, workers answer the queries. **Screen** launches nothing at all.

The size of a round and the kind of worker both change at the escalation round, ESC_ROUND (default 4). Before it, a round may hold at most WAVE queries (default 4), each answered by a `math-proof-worker`. From ESC_ROUND on, the cap is WAVE_DEEP (default 10) and every worker is a `math-proof-worker-deep`. The cap is written into the plan brief and passed again to the check command, and the two numbers must agree. Passing WAVE to the check in round ESC_ROUND or later would silently set part of the wave aside.

Within a wave, each query file gets its own worker, and all of them are launched in one message. Queries that come back unanswered are re-run once. After that the FLOOR stop rule applies, where the floor is the fewest queries of the wave that may come back answered or partial.

Screening is folded into the following round. The plan judge of round r+1 reviews the answers of round r and writes DIR/judge/screen_r{r}.md. At the start of that round's check step, each verdict, " | OK" or " | DEGENERATE: …", is appended to the matching query line in DIR/index.md. A DEGENERATE verdict is only recorded and triggers no re-run.